To replace a vault or a vault credential in Claude Managed Agents (beta), issue both Claude API calls, removing the old one and creating the new one, on your own machine, CI or servers. Doing it in the sandbox risks leaving nothing usable: with the session's organization's key the archive or delete is not blocked and makes the affected credentials unusable from then on, while the create request can be rejected whichever key it carries. This pitfall arises in `limited` cloud sandboxes.